`workflowSizeGuideline` is a Claude Code settings key added in version 2.1.219 (July 24, 2026). It allowed the advisory Dynamic workflow size guideline to be set from any settings file, and the matching `/config` row was hidden while a settings file set it. The same release changed dynamic workflows to default to the medium guideline, which aims for fewer than 15 agents. Another size, or unrestricted, could be chosen with Dynamic workflow size in `/config`.